**Q: I've always assumed that agents talking directly to each other, with no boss agent in the middle, would do worse than a supervised setup. Is that right?**

Not according to the early benchmarking cited in Anthropic's "Building Effective AI Agents" guide, which found that "swarm architecture slightly outperforms supervisor architecture across the board." The reason given is that agents can collaborate directly, without supervisory translation layers between them.

The guide calls this design a network, or peer-to-peer, architecture. It uses many-to-many communication, in which any agent can communicate directly with any other agent, and this eliminates hierarchical bottlenecks. Two qualifications apply: the reported advantage is slight and comes from early benchmarking, and the guide lists network architectures among its emerging patterns.